**Advisor nudge timing: measure first**

The advisor nudge is a user message prompting an executor model to call the Claude API's beta advisor tool. Sent too soon, it can trigger a consult before the executor has read the problem or collected context, and that consult can displace one that would have been better timed. Start by measuring the turn at which your executor first calls the advisor without a nudge. If calls already come reliably, typically from turn N onward, set your loop's `NUDGE_TURN` constant, the assistant turn before which the nudge is injected, to a value above N.